A `tool_result` block carries a tool's output in the Claude Messages API and is written with three keys. `"type"` is `"tool_result"`. `tool_use_id` is copied from the `id` of the `tool_use` block being answered, which is Claude's call to the tool. `content` holds the output. The block goes in a message whose role is `"user"`:

```json
{"role": "user", "content": [
  {"type": "tool_result", "tool_use_id": "toolu_abc123", "content": "72°F and sunny"}
]}
```